The treasurer of a university endowment needs to know when money will come in from its bonds, and whether many of them mature in the same few months.

In the partner-built LSEG Financial Analytics Plugin, held in Anthropic's anthropics/financial-services repository, the `/review-fi-portfolio` command handles this in its fourth step, "Project Cashflows". It tells Claude to call `yieldbook_cashflow`, a YieldBook analytics tool, for each bond. Claude is then to aggregate the results into a quarterly cashflow waterfall, a view of the portfolio's projected cashflows quarter by quarter, and to flag periods with concentrated maturities.

For the treasurer, the waterfall shows the timing of payments by quarter, and the flags mark the periods in which maturities bunch together. The waterfall also appears in the command's final report.